A developer planning a wallet-tracking app has questions to settle before writing any code. She needs to know whether a particular chain is covered, which table holds the transfers she cares about, and what one puzzling column actually means.

These are questions about Allium itself, and the Allium plugin for Claude assigns them to its docs-expert agent. The plugin's listing in the Claude marketplace says to use docs-expert for what data exists, which table holds it, what a column means, which product to use, what chains are covered, and how the APIs behave. Her three questions fall under chain coverage, table location and column meaning. When she later wonders which Allium product fits her app or how its APIs behave, docs-expert covers those questions too.